Setting up Terraform for a podcast-transcript summarizer on the Claude API, a developer needs to tell it which organization to act in. He doesn't know where the identifier lives or how to supply it without typing it into the file.

On the Claude API, the Anthropic Terraform provider (`anthropics/anthropic`, in beta) requires `organization_id`, and the provider block is the only place that sets it. The way to feed it from the environment is a declared variable:

```hcl
variable "organization_id" {
  type = string
}

provider "anthropic" {
  organization_id = var.organization_id
}
```

He then exports `TF_VAR_organization_id`, which fills that variable. The value is a UUID shown on the Claude Console's Organization settings page. After a login with the Anthropic CLI, `ant auth status` displays it too.